Amara is helping her brother launch a landscaping company. She expects to collect a few purchases, review the list, and change her mind at least once before anyone pays. Later, once he is a customer, he will want a business email address. She wants to know whether a chat plugin covers both jobs.

The GoDaddy plugin for Claude lists tools for each. Its three cart tools are `create_cart`, `get_cart` and `update_cart`, whose names correspond to starting a cart, retrieving it and changing it. Payment for the cart takes place on GoDaddy.com.

For email, the plugin has two mailbox tools: `check_mailbox_eligibility` and `create_mailbox`. The plugin's listing in the Claude marketplace presents setting up new mailboxes as something for people who are already GoDaddy customers, so that step applies to her brother once he is one.